Forty-one operations on 26 path templates make up the Zoom Mail API, all beneath the prefix `/emails/mailboxes/{email}/`. They fall into 10 tags. Messages is the largest with 10 operations. Drafts, Labels and Threads have 6 each, Settings.Delegates and Settings.Filters have 4 each, and Settings has 2. History, Mailbox and Messages.Attachments have 1 each. These counts come from `references/mail.md`, the Mail reference in the partner-built Zoom plugin for Claude.